# Worked example: one Claude Code hook, four computers

An administrator uses the Enterprise Admin Console to give everyone a `PreToolUse` hook, which runs a program before matching tool calls. Its `onFailure` is `block`. All four computers run Claude Code 2.1.336 or later.

**Computer A** has no managed settings, no other organization's commands have run on it, and the program is installed. A computer applies the console's `hooks` and `statusLine` only if it accepts the organization's commands, and this one does. The hook runs in the terminal.

**Computer B** matches A, except that nobody installed the program. The console delivers only the setting, not the executable. Because `onFailure` is `block`, Claude Code blocks every tool call that the hook matches.

**Computer C** has no managed settings either, but a different organization's commands ran in the developer's user account 12 days ago. That falls within the last 30 days, so the computer doesn't accept this organization's commands. Since the JSON sets `hooks`, Claude Code doesn't use the organization's connection here. It won't start unless the developer or the computer sets a provider.

**Computer D** has Claude Code managed settings, and its developer works in Claude Desktop 19.56994.0 or later. The hook runs in Code sessions on that computer only if the managed settings contain `"parentSettingsBehavior": "merge"` and don't set `allowManagedHooksOnly` to `true`. Even with both conditions met, the hook doesn't run in SSH or WSL sessions, in tasks, or in chats.